**CodeRabbit only reviews code that a Claude agent wrote, right?**

No. Although CodeRabbit is powered by Claude, its Claude Marketplace listing describes its AI code review as agent-agnostic, meaning it is not tied to one particular coding agent. The review runs on every pull request (PR), and its purpose is to catch critical bugs before they reach production. The listing makes two further claims about quality: it calls the review "the most thorough" and says it catches "critical issues that others miss." Those comparisons are the listing's own assertions about CodeRabbit.